**How to prepare Amazon Bedrock for Claude user profiles**

User profiles attribute Claude requests to your end customers. Before an AWS account sends user profile IDs to Amazon Bedrock, work through these steps.

1. **Choose the organization that will create the profiles.** For Bedrock, this is an organization on the Claude API, or alternatively one on Claude Platform on AWS. Take care with the choice, because you can't unlink an account yourself once it is linked.
2. **Plan for zero data retention (ZDR) if you offer it.** If your end customers are offered ZDR, work out with your Anthropic account team how traffic will be separated. Do this before you create any link.
3. **List the AWS accounts involved.** Every account that will send user profile IDs to Bedrock needs a link to the organization from step 1.
4. **Start the link from AWS where required.** An account for which you want Enterprise Frontier Safeguards or ZDR must always have its link started on the AWS side. Your Anthropic account team can tell you how.
5. **Link the remaining accounts from the Verification Portal.** Afterward, let your account team know which accounts you linked.
6. **Update your code.** You can have Claude Code do this with the `/claude-api user-profiles` subcommand. The code that it writes places each ID where your cloud platform expects it. The subcommand does not link accounts, projects, or organizations, so steps 4 and 5 remain your job.